Backslashes litter the setup script of a spreadsheet-coaching product: its agent's prompt teaches references like `$A$1`, and the developer escaped each dollar sign by hand to stop the shell from touching them.

When the body goes to Anthropic's `ant` CLI as a heredoc (text placed inline in the script up to a closing marker), quoting the opening delimiter as `<<'YAML'` disables shell expansion inside it. The whole Claude Managed Agents (beta) definition then fits in the body as written, with a name, a model, a multi-line `system: |` prompt and a `tools:` list:

```sh
ant beta:agents create <<'YAML'
name: Spreadsheet Coach
model: claude-opus-5-6
system: |
  You coach spreadsheet users.
  Explain absolute references such as $A$1.
tools:
  - type: agent_toolset_20260401
    default_config: {permission_policy: {type: auto}}
    configs:
      - {name: web_fetch, enabled: false}
      - {name: web_search, enabled: false}
YAML
```

Both web tools are false because this agent doesn't need the web.